Parsing the error text of a denied Workload Identity Federation exchange will not reveal which check rejected the JWT. Anthropic hides that detail deliberately so that nobody can probe a federation rule's configuration by comparing responses. Whether the signature, the issuer, the expiry or the rule's claims caused the denial, the token exchange answers with status 401, error type `authentication_error`, and the unchanging message `Authentication failed`.